**`null` in PHP and `nil` in Ruby as credential arguments**

`null` given to a credential argument of the PHP `Anthropic\Client`, or `nil` given to one of Ruby's `Anthropic::Client.new`, counts as not passing it. This holds in the SDK releases for Claude API version `2026-10-21`. Once a credential does count as passed, the client uses it and takes nothing from the environment or from a profile on disk. PHP treats only `null` as absent, so an empty string counts as passed:

```php
$client = new Client(apiKey: ''); // sends no credential, even with ANTHROPIC_API_KEY set
```